Hana maintains a TypeScript server that exposes her warehouse's inventory to a model. She wants machine-readable results and wonders whether putting the data in a structured field is enough, or whether the text part must repeat it.

According to the mcp-builder skill's SDK v2 guide in anthropics/skills, the MCP spec says that a tool result containing `structuredContent` SHOULD also carry the same data serialized as JSON in a text block. `structuredContent` is the part of a result that holds data as an object instead of prose.

The guide turns that into two rules tied to the `response_format` argument. In JSON mode, the tool returns the data as `structuredContent` and uses its `JSON.stringify` output as the text. In Markdown mode, the tool returns only the Markdown text. Hana's JSON results thus hold the inventory twice in matching forms, and her Markdown results hold no `structuredContent` at all.